Scores for an elevator-dispatch agent on the Claude API drift by several points from night to night, though nobody has touched the prompt. The developer needs a list of suspects to check in the test code before drawing conclusions about the agent.

Four features of an eval setup add run-to-run variance unrelated to the system under test:

- Unseeded randomness, such as picking test buildings at random.
- Unordered iteration that reaches the model or the grader (the scoring step), such as a set of floor requests listed differently each time.
- Timestamp-dependent paths, such as a working directory named after the start time.
- Stochastic simulators without a fixed seed, such as the passenger-arrival simulator this team uses.

The corrections are to pin the seeds, sort whatever is order-sensitive, and use the sampling parameters intended for production.